**Thinking continues after it was turned off on Bedrock or Foundry**

If Claude Code is connected through Amazon Bedrock, Microsoft Foundry, or another third-party provider, and the model keeps reasoning with thinking switched off, that can be expected behavior. The off setting doesn't guarantee that thinking stops there for models in which thinking is optional step by step, a feature called adaptive reasoning. Choose a lower effort level, for instance through `/effort`, to cut the amount of thinking.